A new hire inherits a spreadsheet of unlabelled identifiers from the colleague who set up the team's OIDC access to Anthropic. He must work out which value goes into which request field.

The prefixes tell him. The Claude API's Create Federation Rule endpoint (`POST /v1/organizations/federation_rules`), which binds an external OIDC identity to Anthropic, refers to objects by tagged IDs. Its example uses four prefixes:

- `fdis_` marks a federation issuer, as in `fdis_01SDCCSbTxrXDpWc1phhtcfK`, and belongs in `issuer_id`.
- `svac_` marks a service account and belongs in `target.service_account_id`.
- `wrkspc_` marks a workspace, as in `wrkspc_01AbCdEfGhJkLmNpQrStUvWx`, and belongs in `workspace_id`.
- `fdrl_` marks a federation rule and appears as the `id` in the response.

He should take care with `fdis_` and `fdrl_`, which look alike. An invalid issuer or service account reference is rejected with a 400 error, and the workspace reference is validated too.